**Q: "Deep subset" sounds vague to me. What are the actual rules for objects, arrays and plain values in the Anthropic SDK accumulator fixtures?**

The fixtures README in anthropics/anthropic-sdk-php defines them for comparing the expected message in `<case>.json` with the message actually accumulated from a stream. For an expected object, every key must be present in the actual value and must match recursively. An expected array must have the same length as the actual array and is matched element-wise, so an actual array with an extra or missing element fails. An expected scalar must equal the actual value. A fourth rule treats an expected `null` as a wildcard for any encoding of "no value".